The workspace member endpoints of the Claude API's beta Organization group cover five operations. List Workspace Members and Create Workspace Member use the `members` collection of a workspace. Get, Update and Delete Workspace Member address one person by `user_id`, and the update is made with `POST`.

```
GET    /v1/organizations/workspaces/{workspace_id}/members
POST   /v1/organizations/workspaces/{workspace_id}/members
GET    /v1/organizations/workspaces/{workspace_id}/members/{user_id}
POST   /v1/organizations/workspaces/{workspace_id}/members/{user_id}
DELETE /v1/organizations/workspaces/{workspace_id}/members/{user_id}
```